At a university, a scheduling coordinator named Helen uses a Slack channel that the admissions and registrar workspaces both share. She mentions `@Claude` to sort out orientation time slots and receives a notice that starts "Claude is off in channels shared across your Slack workspaces" in place of an answer.

Both workspaces sit inside one Slack Enterprise Grid, and the channel spans them. In Claude Tag, which brings Claude into Slack through `@Claude` mentions, an admin can turn Claude off for channels shared across workspaces. When an admin has done so, a mention in such a channel can produce this notice.

Helen can get her answer by moving the conversation to an internal channel that belongs to a single workspace, or to a DM, and mentioning Claude there. Changing the setting is a matter for her admin, the person who manages the organization's Claude account at claude.ai.